Someone at a podcast network gets paged at night whenever a 503 or 529 comes back from Claude Platform's Compliance API, and rerunning the job by hand tends to work. The job can do that itself. Compliance API 502, 503, 504 and 529 errors are transient and should be retried with exponential backoff, meaning a longer wait after each failed attempt. The retry is skipped when the `x-should-retry` header is `false`. Three cases are exceptions with their own handling: local sessions temporarily unavailable, a delete not run, and Security posture errors. In Python, with a `requests` response and those exceptions handled separately:

```python
import time

if response.status_code in (502, 503, 504, 529):
    if response.headers.get("x-should-retry") != "false":
        time.sleep(2 ** attempt)  # attempt counts from 0; then retry
```